**Q: I saw Brevo in the Claude marketplace. What is it, exactly?**

Brevo is listed in the Claude marketplace as a plugin, at claude.com/marketplace/plugins/brevo. Its job is to connect your Brevo account to Claude. The listing sums it up with the tagline "Analyze campaigns, know your audience and create drafts", and those three phrases match what it describes: looking at email campaign performance and A/B test results, looking up contacts and audience segments, and producing drafts of email and SMS campaigns as well as HTML email templates. The page carries an "Add to Claude" button for making the connection.